A market analyst named Tomás splits a large vendor comparison over two working days. He wants Monday's agent run to leave notes that Tuesday's run can pick up, but his prompt only asks for a comparison and never mentions tomorrow.

With the Claude API's memory tool (`memory_20250818`), Claude writes files under `/memories` through tool calls that Tomás's application executes. His task prompt can state both where the notes go and who will use them. The first-session prompt in the Claude Cookbook context engineering notebook (March 20, 2026) does so in its last sentence:

```python
S1_TASK = """Compare four model organisms for aging research: C. elegans, mouse,
killifish, and yeast. For each one, summarize lifespan, genetic tractability,
and translational relevance. Read the review documents and save your
comparative findings to /memories so a follow-up session can build on them."""
```

Tomás can keep that final clause and replace the organisms and criteria with his vendors.